Dmitri maintains an internal ticketing tool exposed through a Model Context Protocol (MCP) server, with an interactive panel shown in the host. He has noticed unclear behavior around when the panel starts up, what survives between uses and how it gets cleaned up, and he doesn't know which community group to raise it with.

These are app lifecycle questions, and they belong to the MCP Apps Working Group, which maintains MCP Apps, the official extension for interactive user interfaces over MCP. Its scope takes in how apps are declared, initialized, persisted and torn down. UI resource declaration and tool metadata are part of that same area. Dmitri can bring his findings to the group's `#mcp-apps-wg` Discord channel. A change to the lifecycle of base MCP itself is different: it goes through the SEP process and is outside this group's ownership.